**Failures that raise no error in a Claude cost-reduction search**

Some mistakes in an eval-driven cost search stop the run. Others let it finish with a plausible but wrong answer. Three of the second kind deserve a planned defense.

**A legacy thinking setting that still runs.** Compare two forms seen in a measured migration. The dated budget-tokens shape failed loudly: every current Claude model rejected it at the field level, which probes verified, and it was re-authored before comparisons could begin. The period-correct form runs everywhere and quietly inflates cost. Because nothing forces anyone to notice, it does more harm than the crash. The defense is to audit the request config before measuring.

**A search that never visits the best cell.** Fixing the model at default effort and then tuning effort produces a tidy result, yet the "stronger model at lower effort" configuration is invisible to that procedure. Running the full factorial grid of models and effort levels does expose it, at the price of every cell, most of them in the expensive corner. The defense is to treat model × effort as a single surface and search it with a staircase walk, which follows the boundary of cells that meet the quality floor.

**A walk that prunes the wrong cells.** The staircase walk has its own quiet failure. It assumes that, with effort held constant, quality rises from one model tier to the next. Every measured pair agreed with that, but where the relationship bends, the walk mis-prunes. The defense is to name the assumption in the plan and keep the registered confirm run, which exists partly to catch this case.